Grace administers the Claude Console organization of an architecture firm. Over the year, the firm connected three outside apps so that Anthropic bills it for their Claude usage. One app is costing more than expected, and another is no longer in use.

These connections come from linked billing, which is in beta, and customers manage all of them on the Linked platforms page in the Claude Console. There Grace can set a monthly spend limit for the expensive app and unlink the unused one at any time. The firm's Admin and Billing members usually get an email confirming a link after it's approved, and another when the firm unlinks. Platforms that offer linked billing are advised to link to the Linked platforms page from their own app, so Grace may also find a shortcut there.